**Q: We're adding strict tool use to an older Claude Messages API service in Python. Its `stop_reason` dispatch ends in `case _:`, which returns the first text block. Does that code have to change?**

Yes, it needs one more branch. Your default accepts any value it doesn't list as a finished answer. With strict tools or structured outputs, a response can in rare cases fail to match your schema, and models later than Claude 5.5 can flag that with `schema_enforcement_failed`. Without its own case, that value falls into the default and the mismatched output passes as complete.

```python
match response.stop_reason:
    case "schema_enforcement_failed":
        return None  # discard; don't run its tool calls
    case _:
        return next(
            (block.text for block in response.content if block.type == "text"),
            "",
        )
```

Keep your existing cases alongside the new one, above the default.